**Can I see which files and repos a Managed Agents session had when I archive it?**

*Our sessions mount uploads and GitHub repos. Is any of that in the archive response?*

Yes, in the session's `resources` list. The example response of Archive Session (Managed Agents beta, Claude API) shows two resources, each with an ID prefixed `sesrsc_`. A `file` resource has a `file_id` and a `mount_path`. A `github_repository` resource has a `url`, a `mount_path` and a `checkout`. With timestamps omitted:

```json
"resources": [
  {
    "id": "sesrsc_011CZkZBJq5dWxk9fVLNcPht",
    "file_id": "file_011CNha8iCJcU1wXNR6q4V8w",
    "mount_path": "/uploads/receipt.pdf",
    "type": "file"
  },
  {
    "id": "sesrsc_011CZkZCKr6eXym1gWMPdQiu",
    "mount_path": "/workspace/example-repo",
    "type": "github_repository",
    "url": "https://github.com/example-org/example-repo",
    "checkout": { "name": "main", "type": "branch" }
  }
]
```

Here the repository is checked out at the branch `main`.